Over two years, the notes describing a parking-garage company's reservation API have piled up in the order people thought of them. The developer now wants to bundle them for Claude and is looking for a skeleton to pour them into.

In an Agent Skill, material like this goes in a reference file linked from `SKILL.md`, the main instruction file. Files longer than 100 lines should begin with a table of contents, and Anthropic's example shows the shape:

```markdown
# API Reference

## Contents
- Authentication and setup
- Core methods (create, read, update, delete)
- Advanced features (batch operations, webhooks)
- Error handling patterns
- Code examples

## Authentication and setup
...

## Core methods
...
```

The title comes first, the `## Contents` bullet list follows, and then come `##` sections named to match the bullets. Even a partial preview shows Claude all five topics, after which it can read everything or jump to one section.